GitHub access and network access can both open an outbound path from Claude Code cloud sessions under the unified HIPAA configuration, the Claude Enterprise setting for organizations that handle protected health information. The organization's Business Associate Agreement (BAA) with Anthropic doesn't cover data that leaves through either path. Review the organization's own network policy before deciding on them. Leaving GitHub off doesn't close that path fully, because sessions can still use GitHub accounts that developers connected before the configuration was applied.